Quality managers and estimators check the figures in a report first, according to the Claude for Manufacturing plugin in Anthropic's claude-plugins-official repository. That makes one error especially costly: an analysis that was done correctly, followed by a summary recalled from memory, in which a count or ratio comes out wrong yet reads as fully certain. A ratio given as 3.1× the control limit when the real division yields 2.36 is one of the plugin's illustrations. Preventing this pattern is the stated purpose of the plugin's computed-figures rule, kept in `computed-figures.md`.